**Arithmetic exercise: does a translation job fit within Claude API limits?**

A publisher wants to translate product descriptions with the Messages API (`POST /v1/messages`) of the Claude API. The workload figures below are invented for the exercise and are not the limits of any tier.

*Planned load:* 40 requests each minute, at roughly 2,000 tokens per request.

*Question 1: which two rates does this produce?* The request rate is 40 RPM, where RPM is short for requests per minute. The token rate is 40 × 2,000 = 80,000 TPM, or tokens per minute. Every usage tier on the Claude API caps both quantities, so each figure has to be compared with its own maximum. Doubling the length of the descriptions would leave RPM at 40 and raise TPM to 160,000.

*Question 2: if both rates fit, is the plan complete?* One check remains. Rate limits count requests and tokens over a minute, whereas a spend limit counts cost over a month. A job that respects the per-minute caps all day still has to stay under the monthly cost ceiling.

*Question 3: can the publisher start on whichever tier suits these numbers?* It cannot pick its starting point. The organization is put on a tier automatically, and it can climb to a higher one as time passes.

*Question 4: what if 80,000 TPM is more than the current tier allows?* The publisher can request higher limits for its organization. To refine the estimate first, it can measure real descriptions with the Token Counting API (`POST /v1/messages/count_tokens`), which counts a message's tokens before the message is sent.